The RAG with chain-of-thought classifier in the Claude Cookbook guide "Classification with Claude" (May 19, 2024) gives Claude retrieved example tickets and has it reason step by step before labeling an insurance support ticket. On the 68-ticket test set, it scored 1.00 precision and 1.00 recall in 8 of the 10 categories. The two exceptions were both about billing: Billing Disputes had precision 0.82 (recall 1.00), and Billing Inquiries had recall 0.67 (precision 1.00). The Python notebook that reports these scores is configured for `claude-haiku-5-5`.